# Worked example: reading one local session transcript

A developer pulls a session from the Claude Compliance API with `GET /v1/compliance/apps/sessions/local/{local_session_id}/messages` and goes through the `data` array, whose entries have type `compliance_local_session_message` and arrive in call order.

**A user-role block nobody typed.** It contains the project's CLAUDE.md. Project-level instructions are included in the stream as a user-role context block.

**A marker where the system prompt would be.** The request had set `system`, so a presence-only marker message appears without the text. The developer finds no `tools[]` definitions and no extended-thinking content, because neither is ever included.

**An assistant message with `provenance.type` of `client_asserted`.** The client supplied this content as conversation history, and its authorship is unverified. This type never appears on user-role messages. A second type, `synthetic_marker`, identifies markers that the endpoint itself generated. Normal request or client processing can produce either type, so neither shows that the client modified anything.

**Familiar block types.** Content is discriminated as `text`, `tool_use` or `tool_result`, matching the claude.ai chat-messages endpoint. The differences are that tool blocks lack `integration_name` and `mcp_server_url`, and `text` blocks add `truncated`.

**A repeated timestamp across pages.** The last message of page one and the first of page two share a `created_at` value (RFC 3339, UTC). They belong to one call: a call's messages carry its timestamp and follow in transcript order, and a page boundary may split them.

**A later read.** After older turns age out of retention, the remaining turns keep their `clsm_` identifiers. The `retention_elapsed` placeholder that replaces the expired turns has its own distinct ID, which changes only when further turns age out.